**Briefing: selected Zoom Phone scopes grouped by action**

The second segment of a Zoom Phone granular scope names an action such as `read`, `write`, `update` or `delete`. This briefing sorts selected call log and call queue endpoints by that action, as listed in the granular OAuth scopes reference of the Zoom plugin (anthropics/knowledge-work-plugins). Every call queue scope below is listed with an `:admin` or `:master` suffix.

**Read.** `phone:read:list_call_queues` serves both List call queues and List call queue analytics. Get call queue recordings uses `phone:read:list_call_queue_recordings`, and List call queue members uses `phone:read:list_call_queue_members`. In the Call Logs table, Get User AI Call Summary Detail lists `phone:read:ai_call_summary` in three forms: unsuffixed, `phone:read:ai_call_summary:admin` and `phone:read:ai_call_summary:master`.

**Write.** `phone:write:call_queue_member` belongs to Add members to a call queue, and `phone:write:call_queue_policy` belongs to Add a policy subsetting to a call queue.

**Update.** Changing an existing subsetting through Update a call queue's policy subsetting uses `phone:update:call_queue_policy`.

**Delete.** Some delete scopes cover more than one endpoint. `phone:delete:call_queue_member` is listed for Unassign a member and also for Unassign all members. Delete a user's call history and Delete a user's call log share `phone:delete:call_log`, `phone:delete:call_log:admin` and `phone:delete:call_log:master`. Delete a CQ policy setting uses `phone:delete:call_queue_policy`.

Among the endpoints above, the unsuffixed forms belong to the AI call summary endpoint and the two endpoints that delete a user's call log or call history.